**Q: Which cloud key services can hold our key for Claude? We run on Azure.**

Azure works. With customer-managed encryption keys (CMEK), your organization provisions the key in one of three services: AWS KMS, Google Cloud KMS, or Azure Key Vault. For you, that means creating the key in your own Azure Key Vault and having Anthropic use it to encrypt certain data in Claude, such as chats, projects, and files.

The key service is yours in all three cases, and your organization does the provisioning. A setup guide for each of the providers is on the "Customer-managed encryption keys" page in the Claude API Docs. CMEK is limited to eligible organizations on Enterprise plans and the Claude Platform.